**Detecting a silent connection on Amazon Bedrock**

Chidi is moving his team's Claude Code from the direct Anthropic API to Amazon Bedrock. He relied on the check that aborts a stream when the wire goes completely quiet, and he wants to keep it.

That check is the byte-level watchdog, which fires when no bytes arrive, including SSE keep-alive pings. It runs on the direct Anthropic API, Claude Platform on AWS, and gateway connections, including a custom `ANTHROPIC_BASE_URL`. On Amazon Bedrock it is opt-in and covers `vnd.amazon.eventstream` responses. Chidi sets this before launching Claude Code:

```bash
export CLAUDE_ENABLE_BYTE_WATCHDOG_BEDROCK=1
```

The default timeout on Bedrock is 300 seconds.

A sister team on Google Cloud's Agent Platform can't do the same. The watchdog doesn't run there or on Microsoft Foundry, and `CLAUDE_ENABLE_BYTE_WATCHDOG=1` doesn't extend it to a connection type it doesn't cover.